Dmitri runs a warehouse dashboard whose Python helper functions sometimes fail. When Claude asks for one and it breaks, he wants a clear way to say that the call went wrong, so that a failure isn't presented like a normal answer.

The Claude API gives him a flag for that. The tool result block, which reports a function's outcome back to Claude inside a user message, has an `is_error` property. It is True if an error occurred while running the tool. A successful run uses False, as here:

```python
{
    "type": "tool_result",
    "tool_use_id": tool_use.id,
    "content": "15:04:22",
    "is_error": False
}
```

On a failed run Dmitri sets `"is_error": True` instead. The other rules stay in place: `tool_use_id` matches the `id` of Claude's tool use block, and `content` is a string.